"Every major technology shift has been carried by a trained, trusted workforce, and AI is no different." That argument appeared in Anthropic's Claude certification announcement of July 23, 2026, together with a prediction that the companies pulling ahead over the following twelve months would be those with enough skilled people to apply Claude to their hardest problems. Both statements came from Steve Corfield, head of global business development and partnerships.